A green "verified" badge covers the entire row in a stargazing guide app's internal viewer, once a record of an Anthropic staff view passes its proof check. The developer wonders whether every cell deserves the badge.

One cell doesn't. Access Transparency events (`anthropic_access` activities on the Compliance API Activity Feed) can be verified against the organization's transparency log, a beta, append-only, signed record. The `workspace_uuid` field is not among the log's leaf fields, so an inclusion proof says nothing about it, and the viewer should leave it unmarked.

The other field that matters is `transparency_log_leaf_index`, an integer giving the event's position in the log, counted from zero. It is present whenever the event has a leaf and absent otherwise. The code should test whether the key exists, since `0` is a valid position, and skip the proof check when it is missing.